Wrappers around the MobileRTC services get a layer of their own when an iOS app follows the Meeting SDK architecture in the Zoom plugin, a partner-built plugin for Claude hosted in the anthropics/knowledge-work-plugins repository. They are kept apart from the UIKit/SwiftUI app code and from the state machine that orchestrates meetings. The plugin's iOS guide calls this home for the MobileRTC wrappers the SDK adapter layer.